Long meeting transcripts may fail when a Zoom RTMS app sends them to free OpenRouter models (Gemma, Qwen, DeepSeek). That warning comes from the AI Integration Patterns guide of the Zoom plugin for Claude, which offers the remedy "Chunk transcripts, summarize incrementally". In practice the app breaks the transcript into parts and builds the summary step by step. The guide files this problem under the limitation it calls "Context limits".